Olu, a DevOps engineer, is asked to run a Zoom meeting bot on a Linux server with no monitor attached. Some features that worked on a developer's workstation do not work there, and the product manager also wants the Linux client's interface restyled to match the other platforms.

Both issues appear in the known-limitations reference of the Zoom plugin, a partner-built plugin in Anthropic's knowledge-work-plugins repository. Headless operation on Linux, meaning running without a display, requires the X virtual framebuffer (Xvfb) for some features. The requirement covers some features, not every one, and Olu's step is to run Xvfb on the server for those that need it.

On the second request, the reference says UI customization on Linux is limited compared to other platforms. Olu tells the product manager to expect less control over the interface there.